**Two safeguards that a typo can defeat**

Disabling a single MCP tool and holding its calls for approval both depend on a name being right. With the Claude Managed Agents beta on Amazon Bedrock, writing two underscores where the AgentCore Gateway uses three produces a name that matches no tool, and the request is accepted without an error. The tool can then stay enabled, and if the toolset's policy is `auto` or `always_allow`, its calls can proceed without sign-off. The names to check are those in the MCP toolset's `configs` (`Configs` for C# and Go).